**Q: How do I get Databricks CLI auth working with the Databricks plugin for Claude?**

Run the plugin's `/setup` command, which sets up authentication for the Databricks CLI:

```
/setup
```

It works in three steps. First comes an install check. Next it creates a profile, which can use OAuth, a PAT (personal access token) or a service principal, and which can be either workspace-level or account-level. The last step verifies the result. To check things again later, the Databricks plugin's read-only `/doctor` command looks at the CLI, profiles and auth validity.